`stream.isStartShareScreenWithVideoElement()` tells a Zoom Video SDK for Web app which element type to use for screen sharing. A true result means a video element, and anything else means a canvas element. The app checks it before sending a share and before viewing one. Sending begins with `stream.startShareScreen()` and finishes with `stream.stopShareScreen()`.

```typescript
if (stream.isStartShareScreenWithVideoElement()) {
  const video = document.getElementById('share-video');
  await stream.startShareScreen(video as unknown as HTMLCanvasElement);
} else {
  const canvas = document.getElementById('share-canvas');
  await stream.startShareScreen(canvas);
}
```